**Q: Is Claude Mythos 5.2 a more powerful model than Claude Fable 5.2? I assumed the restricted one must be the bigger one.**

It isn't bigger. Claude Mythos 5.2 is the same model as Claude Fable 5.2, and the two share specifications and pricing. Each has a 1M-token context window, a 128K-token max output, and a base price of $8 per million input tokens and $40 per million output tokens. What sets Mythos 5.2 apart is who can use it: Anthropic offers it only to organizations that have been verified through one of its verification programs. You can think of Claude Mythos 5.2 as Claude Fable 5.2 for verified organizations.